**I wrote a validator that rejects any Claude Managed Agents event whose type isn't `something.something`, and I planned to generate webhook handlers from the same names. Any traps?**

There are two. In Claude Managed Agents (beta), the `{domain}.{action}` convention, as in `agent.tool_use` or `session.updated`, applies to persisted events. Event deltas, which exist only on the stream, are the exception, so a strict validator shouldn't hold them to that pattern.

The second trap is the webhook side. Webhook event types form a separate list, and some names differ from their stream counterparts. The stream sends `session.status_idle`, for example, while the webhook type is `session.status_idled`. Check each name against the webhook event types before generating a handler from it.